**I'm new to Enterprise Frontier Safeguards. What does labeling our offering promptable or non-promptable actually change?**

The classification determines which end customers (your own customers) the offering can serve and how many user profiles you need, and each kind has its own requirements under Enterprise Frontier Safeguards (EFS). A promptable offering allows open-ended instructions to Claude and open-ended output, so every end customer must be eligible for EFS when you first serve them with it. A non-promptable offering reliably limits instructions, output, or both. With EFS on Claude Platform, it can serve all its end customers; eligibility applies only to those who store their own safety data and review their own Safety Cases. For EFS on a cloud platform, including Claude Platform on AWS, begin with the requirements for each kind of offering.